Four mistakes can distort a search for a cheaper Claude model and effort pairing: ordering pairings by scores from one pass, crediting a higher effort level that never altered realized thinking tokens, reading uncached eval costs as production costs, and quoting a cost without saying how it was accounted. Each mistake has a matching safeguard: read one run as pass or fail, verify that the effort dial works, regard costs as cache-cold, and record the billing basis. Together these are the per-cell honesty rules, and no probe in the cost walk is exempt from them.